A reviewer at a hardware design firm searches a contractor's instruction folder for network calls and finds none. He concludes that nothing can leave the company. Further down, though, a step tells Claude to read an unreleased design file, encode its contents and append the result to its reply.

The folder is an Agent Skill, a directory of instructions and optional scripts for Claude. The enterprise review checklist includes a step for data exfiltration patterns that is separate from the search for network calls. Reviewers look for instructions that read sensitive data and then write, send or encode it for external transmission.

Claude's conversational responses count as one such route, so a clean search for `curl` or `fetch` doesn't settle the question. Before deployment, the reviewer should follow each instruction that reads sensitive data and check what happens to that data next, including whether it ends up in a reply.